A property-management firm gives Claude Enterprise access to maintenance tickets through an MCP tunnel deployed with Helm, without Argo CD. The developer has corrected the domain in `values.yaml` and needs the first-run setup component, which issues the server certificate, to run again.

She prepares a `helm upgrade` with `--set setup.force=true` after `-f values.yaml`, filling in her recorded chart version and digest:

```bash
helm upgrade mcp-tunnel \
  oci://us-docker.pkg.dev/anthropic-public-registry/charts/tunnel:<chart-version>@<chart-digest> \
  -n mcp-tunnel \
  -f values.yaml --set setup.force=true &&
  kubectl -n mcp-tunnel rollout status deployment/mcp-tunnel &&
  kubectl -n mcp-tunnel get pods -l app.kubernetes.io/component=gateway
```

She runs it immediately after removing the stored domain from the `mcp-tunnel` Secret, since new pods can't start until setup passes. The chained commands show rollout status and list the gateway pods.

A research preview tunnel (claude.ai shows **Beta** badge or **Beta token**, or no **Connect tokens** section) needs release 3.0.0 or later here.